**Q: When we review a finished AI pilot, I suspect users' stories may tell us more than the metrics do. Does Anthropic agree?**

A: It largely does. Anthropic's Enterprise AI Transformation Guide recommends a post-mortem, a review held once each pilot concludes, that starts by examining the numbers but moves beyond surface metrics to understand what unfolded and why. The guide says "anecdotal" proof points are often more informative. Its examples are moments when users discovered unexpected benefits, friction points that emerged in practice, and workarounds that teams invented when the technology didn't quite fit their workflow.